**Our C# client has `BetaRefusalFallbackHandler` installed, so I figure it covers all traffic. One agent runs `claude-sonnet-5-5` and sends `between_tools`. Is it covered too?**

That agent is the exception. A `claude-sonnet-5-5` request that sends `between_tools` can't use `BetaRefusalFallbackHandler`, the beta helper in the Anthropic C# SDK (namespace `Anthropic.Helpers`) that is set in a client's `Handlers` to fall back to another model after a refusal.

The restriction is stated for that combination: the model `claude-sonnet-5-5` together with `between_tools` in the request. Don't count on the handler for those calls. Have the agent's code detect declines by checking whether `response.StopReason` is `"refusal"`, and read `response.StopDetails` for the category and explanation.